Three features of Claude Managed Agents became usable through AWS on May 29, 2026. Developers on Claude Platform on AWS could from then on subscribe to webhooks, use multiagent orchestration, and run tools in self-hosted sandboxes. Because that platform authenticates with IAM, the release came with additions on the permissions side as well. These were a set of new IAM actions and one managed policy, whose exact name is `AnthropicSelfHostedEnvironmentAccess`.